"Can a company multiply its headcount and still move quickly?" A business school student is writing a paper on that question and needs an example with numbers. Tribe AI, a startup building AI products and agents for large companies in regulated industries, supplies one. At the time of Anthropic's case study, Tribe expected to grow its enterprise business sixfold and its team fivefold that year. The case study credits Claude with helping the company scale while preserving the speed of a much smaller team. The student has to be careful with the tense: six times the business and five times the team were Tribe's expectations for the year. They were not reported as final results, so she cites them as a forecast.